Copying a Claude API request body into a Terraform file is the wrong way to configure a resource, as the two formats do not always match. To add a toolset to a Managed Agents agent, for instance, the beta Anthropic Terraform provider expects the tool type as the key of the entry in `tools`:

```hcl
{ agent_toolset_20260401 = {} }
```

The correct argument shapes are documented per resource in two places: the Terraform Registry listing for `anthropics/anthropic` and the `docs/resources/` directory of the provider's GitHub repository.